**Our CI pipeline on GitHub needs to send requests to Claude. Is there a flow where GitHub vouches for the run and Anthropic hands back a temporary credential?**

Yes, that flow is Workload Identity Federation (WIF), and it has three steps. First, the GitHub Actions workflow run requests a signed identity token from GitHub's hosted issuer, `https://token.actions.githubusercontent.com`. Every workflow run can make this request once its job has the `id-token: write` permission. Second, the workflow exchanges the GitHub token for a short-lived Anthropic access token. Third, your CI jobs call the Claude API with that Anthropic access token.

Keep the two tokens apart in your head: GitHub's token describes the run and is the input to the exchange, while the Anthropic token is the credential that your Claude API calls carry.